**My custom instructions vanished after the import, and I can't find them on the old computer to copy them. Where are they?**

A Claude Desktop on third-party (3P) export doesn't move your **Instructions for Claude**, so you copy the text to the new device yourself. The setting is at **Settings > Your Claude**. If the old device runs a version before Claude Desktop 19.9903.0, look in two places instead: **Instructions for Claude** under **Settings > Appearance**, and **Global instructions** under **Settings > Cowork**. Your data stays on the old device after an export, so keep that device until you've copied the text.